**Design note: a status report for organization webhook endpoints**

This note records the decisions behind a scheduled report that calls `GET /v1/organizations/webhooks` in the Claude API and flags endpoints that need attention.

**Availability.** Organization webhook endpoints are a beta feature that Anthropic enables separately for each organization. Before that happens, requests return `404` even when they include `anthropic-beta: webhooks-2026-10-07`. The report always sends that header and treats `404` as "feature not reachable", never as "no endpoints exist". Organizations with HIPAA readiness enabled cannot use the feature, so the report does not apply to them.

**Coverage.** The report is titled "organization endpoints" because the operation omits webhook endpoints that belong to a workspace. A clean report says nothing about workspace-owned endpoints.

**What gets flagged.** A rule based on `state` alone would flag endpoints that the team switched off on purpose. The report looks at `disabled_reason` instead, since that field carries Anthropic's explanation for disabling an endpoint automatically. An empty string covers two cases: the endpoint is enabled, or the organization disabled it. A non-empty value raises an alert that quotes the reason, while a `"disabled"` endpoint with an empty reason is listed without an alert.

**Cursor choice.** The report walks the list forward with `after_id` and avoids `before_id`. That parameter takes an endpoint ID and returns the first `limit` endpoints located before it in list order, which are not necessarily the ones nearest to it. It also narrows `has_more` to endpoints before the cursor, so a `false` value would not show that the whole list had been read.